Swapping one verb is a worthwhile experiment in certain Claude API prompts: "Consider the trade-offs of each shipping option" instead of "Think about the trade-offs of each shipping option." "Reason through" and "evaluate" are two other candidates. The change avoids the word "think" and its related forms, to which one model is especially sensitive when it runs with thinking turned off. That model is Claude Opus 4.5.